**Our team lead rejected my PR because it repairs two thinking-invalidation bugs at once. Isn't that pedantic if both fixes are right?**

Your lead has a practical point. On the Claude API, a prefix mismatch means that something before a replayed `thinking` block changed, and each cause is a separate edit in your code. Put two repairs in one diff and the next measurement gives you a single number: you can't say which repair moved it, or whether one of them did nothing. You also can't revert one without losing the other if a problem shows up later. Split the PR so that each diff addresses one cause, and measure again after each lands, before starting on the next.